**`text_block` and the path without a tool**

`text_block` is the variable that Anthropic's Python support chatbot fills when Claude answers without calling a tool. It receives the first content block of type `"text"`, whose `.text` is saved as an assistant message and returned. The code handles one tool round per user input. If the first response, or the follow-up after a tool, offers no text block to return, an exception is raised.

```python
text_block = next(
    (block for block in response_message.content if block.type == "text"), None
)
if text_block is not None:
    response_text = text_block.text
    self.session_state.messages.append(
        {"role": "assistant", "content": response_text}
    )
    return response_text

raise Exception("An error occurred: Unexpected response type")
```